Vercel's v0 MCP server is the official MCP server for v0, the company's AI app builder. Its Claude marketplace listing names four kinds of work that it supports: importing designs, starting and managing chats, sending prompts, and getting live previews of generated apps. The listing describes these capabilities as available "all in one place".